A principal investigator notices that her students have started pasting lab material into AI chats, each making a separate call about what to include. She is about to try Claude on her own projects and wonders what should come first.

The Claude Academy course AI Fluency for Scientists (beta) puts planning ahead of any handover. Its advice is that before you give an AI your work, you develop a plan for how you will collaborate with it, and you decide what data you feel comfortable sharing with it. The part of the course called "Lay the groundwork" covers this. On finishing it, the investigator would understand different approaches for collaborating with AI and would have her own rules for what she wants to share.